A malformed request inside a batch can stay unnoticed until the whole batch finishes, because that is the point at which validation errors come back. Trying the same input against the Claude Messages API beforehand shows whether it is built correctly. The delay comes from how the Message Batches API works: it checks each request's `params` object, the container for Messages parameters, asynchronously.